The on-call developer for a game-localization pipeline keeps getting paged. The pipeline alerts every time a helper agent disappears, yet many of the alerts lead to nothing wrong, and some arrive just after its own cleanup job has run.

The alert is tied to `session.thread_status_terminated`, an event on the session stream of Claude Managed Agents (beta). In a multiagent session each agent runs in its own thread, and this event reports that a thread has ended. An unrecoverable error is one possible reason. Archiving the thread is another. A third example is an advisor consultation thread whose consultation has ended; an advisor is a model that the primary thread consults mid-turn for guidance. The event alone therefore does not prove a failure. One improvement is to remember which threads the pipeline archived and compare them with the event's `session_thread_id` before paging anyone.